**Oops. I meant to take a colleague out of our "hackathon" workspace in the Claude Console and he's now gone from the whole organization. What did I do wrong?**

Most likely the **Workspace** dropdown on the Members page was showing **All**. In that state, **Remove member** removes the person from your organization rather than from one workspace.

The safe sequence is to pick "hackathon" in the **Workspace** dropdown first, open the three-dot **More actions** menu at the end of the member's row, select **Remove member**, and click **Remove** to confirm. Organization admins and billing members are an exception: while they hold those organization roles, they can't be removed from workspaces.